**Q: My Common Room analytics query failed with "applies only to repAction metrics". I passed `filters.repMetrics` along with `contactsResearched`. What went wrong?**

The filter was paired with a metric that doesn't accept it. The Common Room plugin's manager-report skill says `filters.repMetrics` and `sepDestinations` work only with the `actions` and `records` metrics, and passing them with any other metric produces that error.

`actions` is a count of actions and `records` is a count of distinct records, and both are filtered by `repMetrics`. They can be grouped by any of rep, team, segment, sepDestination, repMetric, actionType, recordType, month or week. To filter on researched contacts, query `records` or `actions` and put the metric name in the filter, for example `repMetrics: ["contactsResearched","tasksMarkedDone"]`.